A hospital operations analyst works with hundreds of staff and countless abbreviations. Setting up Anthropic's productivity plugin, she asks which of them deserve a place in the short file Claude reads first.

The plugin's memory-management skill calls that file, `CLAUDE.md`, the hot cache, and it gives specific contents for it:

- the top ~30 people she interacts with most
- the ~30 most common acronyms and terms
- her active projects, 5–15 of them
- her preferences

The stated goal for the hot cache is to cover 90% of daily decoding needs, where decoding means turning shorthand into full names and meanings. She picks the colleagues and terms that come up most often. The rest still has a home in `memory/glossary.md`, which is searched when something isn't in `CLAUDE.md`.